Three new hires start Monday at a company that makes milking-schedule software for dairy co-ops. One likes the terminal, one wants a desktop window, and one hopes to code from a browser tab. The lead developer must tell each what works now that Claude Enterprise runs under the company's own key, the setup called customer-managed encryption keys (CMEK).

The terminal user is set: Claude Code on the CLI is encrypted with the company's key, including message content.

The desktop user needs an owner's help. Claude Code Desktop is off by default, and an owner can turn it on for local sessions on the Claude Code page under **Organization settings** in claude.ai (claude.ai/admin-settings/claude-code).

The browser user has to choose one of the other two. Claude Code on the web is off, and members can't start new sessions even if an owner turns the product on.